`DISABLE_TELEMETRY` and `DO_NOT_TRACK` can stay set while you use Claude Code Remote Control, which connects a phone or browser to a local session. This holds on a Pro, Max, Ultra, Team, or Enterprise plan, provided `CLAUDE_CODE_DISABLE_FEATURE_FLAGS` and `DISABLE_GROWTHBOOK` are both unset. The exception is an organization that requires Trusted Devices: there, the variable must be unset wherever it is set before Remote Control can be used. On v2.1.154 through v2.1.282, either variable still triggers "Remote Control requires feature-flag evaluation".